When the Zoom RTMS media WebSocket fires its `open` event, the client identifies the stream and describes the media it wants. The Zoom plugin's RTMS lifecycle guide (anthropics/knowledge-work-plugins) puts this in one message with `rtms_stream_id`, `signature`, `media_type`, `payload_encryption` (false in its example), `protocol_version: 1` and a `media_params` object. A Video SDK client places its `session_id` in the field named `meeting_uuid`, where a meeting client places the meeting UUID. This message is the media handshake request, `msg_type: 3`, and its opening lines are:

```javascript
mediaWs.on('open', () => {
  mediaWs.send(JSON.stringify({
    msg_type: 3,                  // Media handshake request
    protocol_version: 1,
    meeting_uuid: idValue,        // meeting_uuid or session_id
```